**Q: I added hooks to my TypeScript Agent SDK app, and I want to see when they start and finish as I loop over `query()` messages. How?**

Set `includeHookEvents: true` in the options you pass to `query()`. The option is a boolean that defaults to `false`. Once it is on, hook lifecycle events appear in the message stream as three message types: `SDKHookStartedMessage`, `SDKHookProgressMessage`, and `SDKHookResponseMessage`.

```typescript
import { query } from "@anthropic-ai/claude-agent-sdk";

for await (const message of query({
  prompt: "Hello",
  options: { includeHookEvents: true },
})) {
  console.log(message);
}
```

If you already see lifecycle events for `SessionStart` and `Setup` hooks without the option, that is expected: those two are always included. Be aware that some hook events, such as `Notification` and `SessionEnd`, never produce an `SDKHookStartedMessage`, even with the option on.